**How broad is the asterisk in a Claude federation rule's `subject_prefix`? I pictured it as matching a single path segment of my Idira SWA identity.**

It's broader than that. In a Workload Identity Federation rule for the Claude API, a `subject_prefix` that ends in `*` admits every workload whose SPIFFE ID starts with the text before it. That makes the character in front of the `*` important for Idira Secure Workload Access (SWA) identities:

```
.../sa/my-service-account*    also matches my-service-account-2
.../sa/my-service-account/*   does not
```

Always keep the `/` before the `*`. Even with it, everything under that prefix gets access, so use the wildcard only when part of the ID changes, such as a pod or container name. Otherwise match the full SPIFFE ID.